**The report builder reuses a round's own files**

The report builder in the claude-api skill's `/claude-api hillclimb` eval loop, whether `build-report.mjs` or `build-report-lite.mjs`, takes its data from files that the round has already written:

```
summary.json
results.jsonl
traces/
change.*
```

Nothing has to be created specially for the report. Once the round's eval runner has exited, the builder can be run on the flow directory, `.claude/hillclimb/<flow>/`, as it stands.